Argo CD and `kubectl apply` installs of a Claude Enterprise MCP tunnel stack are stopped with the Helm scale and wait commands, minus `helm uninstall` and the `&&` before it. On Argo CD, turn off automated sync first. For an install named `mcp-tunnel`:

```bash
kubectl -n mcp-tunnel scale deployment/mcp-tunnel --replicas=0
kubectl -n mcp-tunnel wait --for=delete pod --timeout=330s \
  -l app.kubernetes.io/instance=mcp-tunnel,app.kubernetes.io/component=gateway
```

When the pods are gone, finish the removal. On Argo CD, delete this install's Application. With `kubectl apply`, delete the resources in this install's manifests from the cluster.